**Did Anthropic rerun DeepResearch Bench II with prompt caching off to draw the caching chart?**

**Answer:** No, the uncached figures are a recalculation. The caching chart in Anthropic's cost-and-intelligence guide takes the requests of existing runs and re-prices them with every input token at the uncached rate. In those runs the evaluation harness set the cache breakpoints.

Check the dates before mixing numbers. The caching chart and the effort chart both show runs from October 22, 2026, of Claude Fable 5.1, Claude Opus 5.5, and Claude Sonnet 5.5. They used the same effort levels as the November 3 measurement: `low`, `medium`, and `high` for Fable 5.1, `medium` for Opus 5.5, and `high` for Sonnet 5.5.